# Questions and answers: moving a parser from Safety Case files to the API

Anthropic can write Safety Cases, the cases it sends an organization to review, as files to a bucket in that organization's own cloud account. The same Safety Cases are available from the Safety Cases API, a beta part of the Compliance API. Either route lets a team read and respond. These answers are for a team with a file parser that now wants to read the API.

**Do the field names change?**
No, the files use the API's names. A few fields appear on only one side.

**Which fields does an API Safety Case have?**
It has `type` (`compliance_review_case`), `id` (for example `rvc_01Hq3Zt8KpWv5NcR2yLbXs7D`), `organization_id`, `status` (for example `{"type": "open"}`), `created_at`, `updated_at`, `workspace_id`, `policy_categories` (for example `["cyber"]`), `enforcement_action`, which can be `null`, and `transcripts`. Entries in `transcripts` hold `item_id` and `user_profile_id`.

**What's new to a file parser?**
Two fields that files lack: `type` and `organization_id`.

**What disappears?**
The API has no `schema_version`, `transcripts[].object_key`, or `derived_data_object_keys`. Code that requires them must be relaxed.

**Our parser tests whether the `user_profile_id` key exists. Is that enough?**
It isn't. A file drops the key when there's no value, but the API returns `null`. The API also returns `null` once the message is more than 28 days old.

**Must we still guard against a null close reason?**
Only for files, where `status.reason` can be `null`. In the API, a closed Safety Case always comes with a `status.reason`.

**Do Safety Notices follow the same pattern?**
Yes. For these messages from Anthropic, the file version omits `type` and `organization_id` and adds `schema_version`, with the remaining fields matching the API object.